**Q: Our contract has special rates for Sonnet 4.6 plus 15% off everything. Can Claude Code's cost reporting express both?**

Yes. The managed `modelPricing` setting (v2.1.242 or later) has two optional fields. Used alone, `multiplier` gives a flat discount or markup, and `overrides` gives per-model rates in USD per million tokens. You can set both in `managed-settings.json`:

```json
{
  "modelPricing": {
    "multiplier": 0.85,
    "overrides": {
      "claude-sonnet-4-6": {
        "input": 2.4,
        "output": 12,
        "cacheRead": 0.24,
        "cacheWrite": 3
      }
    }
  }
}
```

This sets contracted rates for Sonnet 4.6 and then reduces every figure by 15%. The multiplier also applies to the Sonnet row, on top of the rates you wrote there.